**Who decides how much Claude Sonnet 5.6 thinks**

Adaptive thinking leaves two decisions to the model: when to think and how much. It is the only thinking mode that Claude Sonnet 5.6 (`claude-sonnet-5-6`) accepts on the Messages API. For anyone migrating, the inability to disable thinking counts as a breaking change, meaning a change that can make a request fail or break the code that handles its response.

The failure is easy to see with code written for Claude Sonnet 5.5, which turns thinking off with `thinking={"type": "between_tools"}`. Claude Sonnet 5.6 answers that setting with a 400 `invalid_request_error`:

```text
"thinking.type.between_tools" is not supported for this model. Use "thinking.type.adaptive" and to minimize thinking, set "output_config.effort" to "low".
```

The message names the control that remains. A developer can neither switch thinking off nor give it a token budget, which leaves effort, set as `output_config.effort`, as the one request parameter that controls how much the model thinks. With the value `"low"`, Claude Sonnet 5.6 thinks less and can skip thinking on simpler requests. The cost is that it checks its work less.

Because thinking takes time, effort is also where work on response speed begins. When responses are too slow, `low` effort is the option to try first. If that isn't enough, the second option works through the prompt: ask the model to think less. That approach can lower quality, especially on tasks that need reasoning.